**Workspace roles without the billing role**

Removing `"workspace_billing"` from the five values of `BetaWorkspaceRole` leaves four: `"workspace_user"`, `"workspace_restricted_developer"`, `"workspace_developer"` and `"workspace_admin"`. The beta Workspaces API on the Claude platform defines a separate type for exactly this shorter list of Workspace roles. Its name, which reflects the missing billing value, is `BetaNoBillingWorkspaceRole`.